Self-hosted sandboxes (beta) in Claude Managed Agents carry two limits on Claude Models on Google Cloud (Anthropic managed). The pre-built workers in the `ant` CLI and in the Python, TypeScript, and Go SDKs don't support this offering, so you implement a worker that calls the Environments Work endpoints directly and holds the IAM permissions for environments. Memory stores (beta) aren't supported in these sandboxes either; run a session that needs them in a cloud environment.